**AWS Agents for DevSecOps: What the Plugin Is**

AWS Agents for DevSecOps is a plugin in the Claude marketplace. It takes the AWS Ops Agent and AWS Security Agent capabilities that a user already has and makes them available inside Claude Code. The user works with them through conversational prompts and does not have to leave the editor.

The marketplace listing names four purposes for the plugin: investigating incidents, reviewing code and executing UAT (user acceptance testing) for release readiness, scanning code for vulnerabilities, and running penetration tests.

Two agents divide this work between them. AWS Ops Agent covers releases and operations. It reviews code changes for release readiness, carries out automated release testing of web and API based applications, responds to operational incidents, and explores topology. AWS Security Agent covers security, with automated code security scanning, penetration testing and vulnerability remediation as its three areas.

According to the listing, the plugin works within a setup that the user has already made. It connects to the user's existing Agent Spaces, and it respects all the IAM (Identity and Access Management) policies, tool allowlists and integration settings that have been configured.

**Review questions**

1. *Which agent reviews a code change before release?* AWS Ops Agent.
2. *Which agent is responsible for vulnerability remediation?* AWS Security Agent.
3. *What does the plugin connect to?* The user's existing Agent Spaces.